Feature-flag requests, usage events, and Sentry's session records, which count sessions and crashes, are tagged with the identifiers of a Claude account sign-in for one group of Claude for M365 users who connect to their organization's own provider. These users sign in with a Claude account because their organization manages the add-in from the Enterprise Admin Console.